Paying for a frontier model only where its judgment is applied is possible when a smaller model, for example Sonnet, carries most of a task and calls the larger one at key moments. Evaluating work before it ships is one such moment. Anthropic calls this Claude Platform pattern the advisor strategy, and it describes the advisor tool as letting smaller models turn to a frontier model only on hitting a wall.